A contractor is wiring a generic HTTP client to change how Claude behaves in a client's Slack workspace. The client has a form for request headers, and she wants to know which version-related ones to fill in.

Update Slack Workspace, the beta Claude API endpoint for Claude Tag workspace settings (`POST /v1/organizations/claude_tag/slack_workspaces/{id}`), accepts two such headers, both marked optional. `anthropic-version` is a string, and `anthropic-beta` is an array of `AnthropicBeta` values. Anthropic's example request sends both, with these values:

```
anthropic-version: 2026-10-21
anthropic-beta: experimental-claude-tag-2026-10-21
```

She can enter those two lines as written to match the example. The same example also sends `Content-Type: application/json` and an `Authorization: Bearer` header that carries the API key.